A finance director gets a wrong total from the company's AI data assistant and asks the engineering team to make it write better queries. The engineer checks and finds that the query ran cleanly; it simply drew on the wrong table.

That outcome fits an argument in Anthropic's June 3, 2026 article "How Anthropic enables self-service data analytics with Claude": analytics accuracy is a context and verification problem, not a code generation issue. The authors locate the difficulty in mapping a user's question to specific, up-to-date entities in the data model and knowing the correct way to work with them. Once that mapping is right, they say, execution and SQL become trivial. Verification is hard because an analytics question often has a single correct answer from a single correct source, with no deterministic way of proving correctness.